The Pmitz plugin for Claude comes from Terpomo Software. In the Claude Marketplace it appears under two categories, Engineering and APIs. Its developer tier is Verified, a label given to plugins from developers whose identity Anthropic has verified, so the tier records that Anthropic has confirmed who the developer is.